The `brand-review` skill in Anthropic's Marketing plugin tells Claude how to find the guidelines to review against. If a brand style guide is configured in local settings, Claude is to use it automatically. If none is configured, Claude is to ask: "Do you have a brand style guide or voice guidelines I should review against? You can paste them, share a file, or describe your brand voice. Otherwise, I'll do a general review for clarity, consistency, and professionalism."